**I'm new to the organization endpoints in the Claude API. How do I see who belongs to one of our workspaces?**

Use the List Workspace Members operation. It is a GET request to the members path of the workspace that you want to inspect:

```
GET /v1/organizations/workspaces/{workspace_id}/members
```

Replace `{workspace_id}` with the ID of the Workspace. The path ends at `/members` and has no user ID in it. Adding `/{user_id}` to the end of a GET request turns it into a different Claude API operation, Get Workspace Member, which retrieves a single member. The method matters too, since a POST to the same `/members` path is Create Workspace Member.